Confirming a sale, advancing a document through its workflow, and creating or updating a record are all writes, meaning actions that change data in an ERP rather than only reading it. Claude can perform them for an e-commerce merchant, subject to a condition: the permissions and workflow rules of the Fulfil app apply to Claude's writes as well. That is how the Claude marketplace listing describes the Fulfil connector.